Taking inventory of Claude Managed Agents resources over raw HTTP follows one pattern for both agents and sessions. Send a `GET` to the same URL that a `POST` would use to create the resource, with no ID after it. Attach `x-api-key`, `anthropic-version: 2026-10-21`, `Content-Type: application/json` and, because the feature is in beta, `anthropic-beta: managed-agents-2026-04-01`. For agents, the collection URL is `https://api.anthropic.com/v1/agents`. For sessions, it is `https://api.anthropic.com/v1/sessions`.